`store.credentials_encryption_key` is the key with which a self-hosted Claude Managed Agents server encrypts the credentials stored in its PostgreSQL database. It is 32 random bytes in base64 and is set only through the environment, as `CMA_STORE__CREDENTIALS_ENCRYPTION_KEY`. If your only copy of the key is lost or overwritten, the credentials that it encrypted are lost as well. Kubernetes installs have one more rule: the Secret that holds the server's keys must contain a `CMA_STORE__CREDENTIALS_ENCRYPTION_KEY` entry, and the entry has to exist even when its value is empty.